The Models overview on Claude Platform compares Claude models along two dimensions: capability and cost. It is one of the resources suggested for developers who have made a first Claude API call and are comfortable with the basics. Because a Messages API request names the model it uses, this comparison helps in deciding which Claude model to put in that request.